**"Split metadata" for MCP tunnels in Claude Enterprise. What is it and when would I pick it?**

It's one of two methods for making OAuth sign-in work through an MCP tunnel. The OAuth metadata documents (the authorization server's metadata and the MCP server's `/.well-known/oauth-protected-resource`) list one hostname for browsers and a tunnel hostname for Claude.

Pick it when nothing calls for the other method, **Tunnel OAuth configuration**. That means no client on your network reads either document to sign in, you can edit both, you accept tunnel hostnames in them, and your authorization server doesn't add its own issuer to the redirect after sign-in, as Keycloak does.

There are two costs. The `issuer` changes for each application that validates it, and connected members might need to connect again.